`.claude/hillclimb/<flow-name>/` is a reasonable default path, not a required one, for the working directory of an eval hill-climbing loop, which improves a Claude-powered app against a fixed eval. The directory can go wherever suits the repo. Its contents allow no such freedom. The report generator reads the tree directly, which makes file names like `results.jsonl` and `change.patch`, and field names like `train_ids`, an exact contract to follow as written.